**Adding a second row to the Claude Code status line**

If model, folder, context usage and cost feel crowded on one row, split them across rows by printing more than once. Claude Code displays whatever the status line script prints in the bar at the bottom of its interface, and every separate output call becomes a separate row. In Python that call is `print`, in Node.js it is `console.log`, and in Bash it is `echo`. Two Python calls, using values taken from the stdin session JSON, give a two-line status line:

```python
print(f"[{model}] 📁 {directory}")
print(f"{pct}% | ${cost:.2f}")
```